Can a customer on AWS choose between not having prompts stored at rest and having data retained with safeguards for protected health information (PHI)? Both options exist on one offering. The first is zero data retention (ZDR, meaning Legacy ZDR), granted on request; the second is HIPAA readiness, which has requirements specific to the platform. That offering is Claude Platform on AWS, whose data retention policy matches that of the first-party Claude API.